**After we file a Safety Case Response in our bucket, can anyone at Anthropic overwrite or amend it there?**

Anthropic's identities can't write or change your Safety Case Responses. In Enterprise Frontier Safeguards (EFS, in beta), a Safety Case Response is your team's part of Safety Correspondence, alongside Safety Cases and Safety Notices. Anthropic's access to the responses in your bucket is read-only: it can read them, and it can read Safety Cases. On Amazon S3 that reading goes through the review role. On Google Cloud Storage the limits are the same: reading of Safety Cases and responses is allowed, writing or changing responses isn't. In both cases Anthropic's identities also can't read your Transcripts.